A freelance developer maintains restaurant allergen-lookup bots for clients on different stacks. In Python she added automatic retries on another model for declined requests, but typing the same class name into her C# and Java editors finds nothing.

The component is the client-side refusal fallback middleware (beta), which retries Claude responses that have `stop_reason: "refusal"`. Each SDK names it differently. C# calls it a handler and Java calls it an interceptor, which explains her empty searches:

- C#: `BetaRefusalFallbackHandler`
- Java: `BetaRefusalFallbackInterceptor`
- Python: `BetaRefusalFallbackMiddleware`
- Ruby: `Anthropic::BetaRefusalFallbackMiddleware`
- PHP: `RefusalFallbackMiddleware`, with no `Beta` prefix
- TypeScript: `betaRefusalFallbackMiddleware()`, with a lowercase first letter
- Go: `betafallback.BetaRefusalFallbackMiddleware()`

The Rust SDK and the `ant` CLI have no version of it under any name.